Skills can be supplied at the agent level or at the session level, and a developer may pick whichever fits. For the session level, a GitHub repository gets mounted on the session and the skills are loaded from it. For the agent level, the skills are attached in an array called `skills` on the agent. These are the two supported ways to use Agent Skills, Claude's reusable bundles of instructions and resources, with Managed Agents on Claude Platform.